**Non-promptable with a single limited side**

Non-promptable status doesn't require limiting both the instructions to Claude and the output from it; one enforced limit is sufficient. A meeting recap limits the instructions alone: the developer writes them, and people get a summary. A shopping assistant limits the output alone: people ask in their own words, and they get only the developer's listings. Each of these Claude offerings is non-promptable, in contrast to a promptable offering, where instructions and output are both open-ended.